**How do I make Claude Code think longer or shorter? Is there a setting?**

Yes. The setting is called effort, and it is the main control in Claude Code for how long Claude thinks. You change it from inside a session with the `/effort` command, for example `/effort high` or `/effort low`.

You may not need to touch it. On most plans and providers, Claude Code starts with the default Opus model running at `medium` effort, and `medium` is plenty for everyday feature work where the scope is clear. Move it only when the task in front of you is harder or lighter than that kind of work.